**Can reasoning be copied into a different chat?**

It cannot on Claude Mythos 5.2 or any other preserved-thinking model in the Claude API. A fork that resends the history exactly as it was up to the split retains its thinking, while every other new conversation has to begin from a summary. When a block turns up in the wrong conversation, look at how sessions are keyed and repair the key instead of hunting for an edited turn. The failure reads `kind=unrelated` / `pattern=foreign_prefix`.